A new systems administrator is documenting her team's Anthropic setup and wants to find out which of the company's own keys, if any, encrypts the data stored for a given Workspace.

She can read `external_key_id` from the `anthropic_workspace` data source in the Anthropic Terraform provider. This string is the ID of the customer-managed encryption key (CMEK) configuration for the Workspace. When it is set, data stored for that Workspace is encrypted with the referenced key.

```hcl
output "key_config" {
  value = data.anthropic_workspace.team.external_key_id
}
```

Two details belong in her notes. Setting the field requires CMEK to be enabled for the organization. The key configurations that the ID points to are created with the External Keys API. In the data source itself the attribute is read-only.